**Decision guide: which pagination fields does this Claude API list use?**

The Claude API has two cursor schemes for list endpoints. A cursor here is a value from one response that tells the next request where to continue. A shared paging helper has to know which scheme an endpoint follows.

**Are you listing Message Batches, Models, or one of several Admin API resources?** These take `after_id` or `before_id` on the request. Their responses return `has_more`, `first_id` and `last_id` instead of `next_page`.

**Are you listing a Claude Managed Agents (beta) resource?** Most of these endpoints use the `page` scheme. The request takes `limit` for the maximum items per page and `page` for an opaque cursor, and the response supplies `next_page`.

**Does the response contain `has_more`?** That field does not settle which scheme is in use. Some `page`-scheme endpoints return a `has_more` boolean next to `next_page`. A helper that sees `has_more` and switches to `after_id` would misread them. The exact fields vary, so check the endpoint's reference page.

**Do you need to step backward in a Managed Agents list?** For now this works only on `GET /v1/sessions`, which returns `prev_page`. The field is `null` on the first page of sessions and absent on endpoints that lack the feature.

| Scheme | Request | Response |
|---|---|---|
| Most Managed Agents lists | `limit`, `page` | `next_page`, plus `prev_page` for sessions |
| Message Batches, Models, several Admin API endpoints | `after_id`, `before_id` | `has_more`, `first_id`, `last_id` |